While adding Claude to a warehouse shift planner written in Java, an engineer wants the model to reason about awkward rosters before replying. He has built a configuration object and is now hunting for a wrapper class to put it in, assuming the request builder only takes some general union type.

No wrapper is needed. In the Claude Java SDK, `MessageCreateParams.Builder` has a direct `.thinking(ThinkingConfigAdaptive)` overload, so the built object goes straight in. It selects adaptive thinking, where Claude decides when and how much to think, the recommended mode for Claude 4.6+ models. The class lives in `com.anthropic.models.messages`.

```java
import com.anthropic.models.messages.MessageCreateParams;
import com.anthropic.models.messages.ThinkingConfigAdaptive;

MessageCreateParams params = MessageCreateParams.builder()
    .model("claude-opus-5-6")
    .maxTokens(16000L)
    .thinking(ThinkingConfigAdaptive.builder().build())
    .addUserMessage("Suggest a roster for six pickers across three shifts.")
    .build();
```